When an MCP server gains a scope after the initial Keycloak setup for a self-hosted Claude Managed Agents deployment, the agents meant to use it may already have Keycloak users. Those existing users need the realm role that was created for the new scope, so the administrator assigns it to them. With the assignments made, the last action for a later-added scope is to run the role removal test.